**Can I filter the remote session transcript down to just the subagent's tool calls?**

There's no marker to filter on. A subagent is a helper that Claude delegates work to during a session in the cloud. In the Claude Enterprise Compliance API, its connector calls, web calls and other tool calls are in the remote session transcript, but they aren't marked as belonging to a subagent.

Get chat messages shows less of that work: the delegation, its result, and the files and artifacts the subagent creates or sends. Coverage also has a gap one level down. If the subagent runs a skill or another subagent, the calls inside it are not always returned.